**Q: I've got a session ID from the Claude API's beta sessions API. How do I see which threads are in that session?**

Call the List Session Threads endpoint. It is a GET request, and the session's ID goes into the path in place of `{session_id}`:

```
GET /v1/sessions/{session_id}/threads
```

No thread ID appears in this path, because the request addresses the session's threads as a collection rather than any single one. The other thread endpoints in the beta sessions API build on the same path by adding a thread ID. Get Session Thread, for instance, is `GET /v1/sessions/{session_id}/threads/{thread_id}`. If your aim is to enumerate a session's threads, List Session Threads at `/v1/sessions/{session_id}/threads` is the one to use.